**Reading a scorecard: what mixed metric results say about a Claude summarization prompt**

A developer testing a prompt that has Claude summarize contracts rarely finishes on the first draft, since prompts often take testing and optimization to become production ready. Improvement depends on a strong empirical evaluation tied to defined success criteria, run as a systematic process with both quantitative and qualitative methods. Three quantitative metrics compare Claude's output with reference summaries, and each row of a scorecard is read according to what its metric measures.

**Low ROUGE.** ROUGE measures how much the generated summary overlaps with a reference written by an expert, and it leans primarily on recall. It is the metric for content coverage, so a weak score raises the question of what the reference contains that Claude's summary lacks.

**Low BLEU.** BLEU began as a machine translation metric and can be adapted to summarization. It measures the precision of n-gram matches, meaning shared runs of consecutive words. Higher scores go with phrases and terminology that resemble the reference, so a weak score points toward different wording.

**Low BLEU with high embedding similarity.** Contextual embedding similarity turns both summaries into vectors (embeddings) and calculates how close they are, often with cosine similarity. A high value indicates that the reference's meaning and context were captured even though the exact words differ. Suppose the reference says "Tenant may not transfer the lease without written approval" and Claude writes "Assignment requires consent in writing." The sentences share few word sequences but express the same rule, and this metric is the one designed to credit that.

These numbers cover only the quantitative side of the evaluation, and the readiness decision also draws on qualitative review of the summaries.